**Q: Am I right that Terraform reports header substitution and body substitution as two separate flags for an environment-variable credential in an Anthropic vault?**

Yes. In the `anthropic_beta_vault_credentials` data source, which belongs to the public-beta Anthropic Terraform provider (`anthropics/anthropic`) and lists a vault's credentials, the attribute `items.auth.environment_variable.injection_location` says where in the outbound request the secret value is substituted. It contains two read-only Booleans. The `body` flag says whether the placeholder is substituted in the request body. The `header` flag says whether the placeholder is substituted in request header values. Those two flags are the only attributes under `injection_location`.